After an approval workflow attaches a bundle of tools to a team's Slack channel through the Claude Tag API (beta, Claude Enterprise plan), the outcome can be confirmed from inside Slack by asking Claude directly. Go to the channel that received the bundle, start a new thread there, and send this message: `@Claude what can you access from this channel?`